After moving to a newer Anthropic SDK or `ant` CLI release, an Admin API script may find that fields it used to read, such as `group_type` on rate limits, are absent although nothing raised an error. The fix is to read the replacement field, `group.type` in that example. These silent removals come with API version `2026-10-21`, the default version in those newer releases.